**Uniqueness of a tunnel's `domain`**

The `domain` of an MCP (Model Context Protocol) tunnel in the Claude API's Tunnels API is the hostname that Anthropic assigns to it. This value is globally unique and is never reused. Archiving the tunnel does not change that: the hostname stays out of circulation afterward. The Tunnels API is in research preview, requires the `anthropic-beta: mcp-tunnels-2026-06-22` header, and may change without a deprecation period.